**If I leave every Git setting untouched on a self-hosted Claude Managed Agents server, what can agents do with repositories?**

They can't use repositories at all, because Git access starts closed. Two settings open it, and neither has a default value. The first, `git.allowed_hostnames` (`CMA_GIT__ALLOWED_HOSTNAMES`), lists the Git hosts that a session's repositories can be on, and without it the server accepts no repositories. The second, `git.allowed_push_refs` (`CMA_GIT__ALLOWED_PUSH_REFS`), lists the branches that agents can push to, and without it no agent can push. Setting only the hosts therefore lets sessions have repositories while pushing stays blocked. After you edit the settings file, restart your servers so the change applies.